Idira's Secrets Manager API returns the settings of a Secure Workload Access (SWA) trust domain, including the OpenID Connect (OIDC) discovery URL that Claude Workload Identity Federation setup requires. Put a Secrets Manager access token in `TOKEN`, then substitute your tenant subdomain for `acme` and your trust domain name for `prod.example.com`:

```bash
curl -sS "https://acme.secretsmgr.cyberark.cloud/api/swa/trust-domains/prod.example.com" \
  -H "Authorization: Token token=\"$TOKEN\"" \
  -H "Accept: application/x.secretsmgr.v2+json"
```

Look for `jwt.discovery_endpoints.oidc_discovery_url` in the response.